The library had only one old Civil Procedure final from Owen's professor, and that exam spent half its points on personal jurisdiction. Owen is tempted to plan his whole review around that topic.

The exam-forecast skill in Anthropic's claude-for-legal law-student plugin, which looks for patterns across a professor's past exams, would caution him first. At intake it checks how many past exams are available. With fewer than 3, it flags the set as a thin sample and notes that pattern inference is weaker. When only 1-2 past exams are available, the skill tells Claude to say so explicitly. Its reason is blunt: "any pattern inferred from 1 exam is noise." Owen's single exam shows what was tested once, and the skill does not present that as a dependable pattern for the upcoming final.